Wedding planners rely on a Claude API tool that turns vendor emails into a run sheet for the day. One sheet has the caterer arriving at 3 p.m. in the overview and 4 p.m. in the detailed schedule. The developer's tool makes one request and shows whatever comes back.

Iterative refinement suits this symptom. Claude's output becomes the input to a follow-up prompt that asks it to verify or expand on its earlier statements, which can catch and correct inconsistencies.

```text
<documents>
{{DOCUMENTS}}
</documents>

The documents above contain the vendor emails and the run sheet you wrote. Verify each statement in the run sheet, and correct any that conflict with each other or with the emails.
```

This advanced technique reduces hallucinations but doesn't remove them entirely, so the planner still validates critical times with vendors.